The default permission mode in Claude Code makes Claude ask you before it makes a risky edit or runs a risky command. Permission modes decide how much Claude Code may do on its own, and default is one of the three most used, alongside plan and acceptEdits. You reach it by pressing Shift+Tab, which cycles through the modes.